**Dispatcher cleanup after errors and deletions**

The dispatcher, which polls the server for work and runs each session's sandbox pod in self-hosted Claude Managed Agents on Kubernetes, frees `/workspace` volumes on two events apart from archiving. A session ended by an error usually loses its volume within about 5 minutes. A deleted session usually loses it within 20 minutes. All freeing pauses while the dispatcher has no connection to the server, and also while the server refuses the dispatcher's environment key.